A café owner wants a promo clip that sounds like her shop on a busy morning. To be safe, she drafts a prompt that names every sound she hopes to hear: chatter, clattering dishes, the espresso machine, traffic outside.

The QuickDesign skill in the anthropics/claude-plugins-community repository advises against that list for Seedance 2.0 reference-to-video (R2V) prompts. Its authors say Seedance produces natural ambient sound on its own. When a prompt enumerates sounds to keep, such as "street noise, café chatter, dish clatter, espresso machine, footsteps", the model treats the list as a script and the audio comes out feeling staged.

The skill's advice is to drop the list and leave its two suppression lines unexpanded:

```
No music score. No subtitles or on-screen text.
```

The skill sums up the approach as "Trust the model."